One cause of the 400 error `only when the call's tool is a custom tool that the request defines` is a custom tool definition that was taken out of a Claude Messages API request. Any call with a running result (`status: "running"`) in `messages` needs its tool's definition, and the need outlasts the call. Restore the definition and keep it in all later requests. Removing just a late result changes nothing, since the running result requires the definition too. The path in the message leads to that running result, which may be old even when the request adds no result.